**Scoring a whole test set in one call**

Testing a Claude classifier means sending every test ticket through it, and making several API requests at once speeds this up. The Claude Cookbook guide "Classification with Claude" (May 19, 2024) wraps the job in one Python function that accepts the ticket texts, the expected labels and a classifier, and that produces accuracy metrics plus a confusion matrix of true versus predicted categories. A fourth argument, `batch_size`, sets the number of concurrent API requests; when it is omitted, the constant `MAXIMUM_CONCURRENT_REQUESTS` applies. That function is `evaluate`, called here on the test texts `X_test` and labels `y_test` with the guide's random-guess baseline.

```python
evaluate(X_test, y_test, random_classifier)
```